A test engineer named Priyesh is reading logs from an automated checkout run and sees two numbers, 412 and 95, recorded for a mouse action. He wants to know where on his screenshot that spot falls and which corner the counting starts from.

In the browser toolset of the Claude Messages API, such a pair belongs to a `BrowserCoordinateTarget`. It names a point in the browser viewport in viewport pixels, and it uses the same frame as a full-viewport screenshot, so Priyesh can find the point directly on such an image. The object carries `type: "coordinate"`, an `x` counting pixels from the viewport's left edge, and a `y` counting pixels from its top edge. Neither number may go below 0.

```json
{"type": "coordinate", "x": 412, "y": 95}
```

That point sits 412 pixels in from the left and 95 pixels down from the top.